A developer is reading the instructions of a multi-agent proof tool and notices that the text given to its judge differs from one round to the next. She wants to know which parts move and when. In the siege skill of the math-proof plugin for Claude Code (`/math-proof:siege`), the plan brief is the instruction text for the judge, the sub-agent that plans each round. It contains placeholders that depend on the round number r. `{CONCLUDE_RULE}` has one wording when r < MIN_ROUNDS and another when r ≥ MIN_ROUNDS. `{HORIZON}` is empty when r ≤ MAX_ROUNDS−2 and holds a warning only in the last two rounds. `{ESC_SUMMARY}` is empty when r < ESC_ROUND, and from ESC_ROUND on it adds four further rules for the running summary.